Effort is a per-request setting on the Claude Platform that trades cost for intelligence, and its default depends on the model. Claude Opus 5.5 defaults to `medium`. Claude Sonnet 5.5 defaults to `high`. Anthropic's cache duration measurement on the Messages API shows both: Claude Opus 5.5 ran at its default of `medium` and again at `high`, while Claude Sonnet 5.5 ran at its default of `high`.